Nadia inherited the secure web gateway at a municipal planning office after her predecessor retired. She has been asked to allow only the office's own Claude for Government accounts on the network, but the handover notes do not include the identifier the rule needs.

For tenant restrictions in Claude for Government, the gateway sets an `Anthropic-Allowed-Tenant-Ids` header listing the permitted tenant IDs, so Nadia needs her office's tenant ID first. Anthropic provides it during onboarding, which makes the office's onboarding records the first place to look. If she does not have it on hand, she can contact Anthropic support and ask for the tenant ID for her deployment. She can recognize the value by its form: `umb_` followed by a lowercase UUID with dashes, such as `umb_00000000-0000-4000-8000-000000000000`.